**Q: Pigment connector for Claude: how many tools, and what are they called?**

There are three. The Claude marketplace listing for Pigment, a connector for analyzing business data from a Pigment workspace without leaving Claude, shows these names under its Tools heading:

- `GetApplications`
- `FindAiMetrics`
- `QueryData`

Each name is written as one word with internal capitals, and the middle one is spelled `FindAiMetrics`, with a lowercase "i" in "Ai". Alongside the three tools, the listing describes what the connector does overall: it lets you query metrics, surface insights, generate forecasts and create reports, and all requests respect your existing permissions and access controls.